For an internal wiki, a developer at a project-management startup is filling in a fact sheet on every vendor feature the product uses. Its agent runs on Claude Managed Agents and stores users' tracker tokens in vaults, which are collections of credentials associated with one end user. The template has a HIPAA column, and she is preparing to research vaults, sessions and the rest one by one.

One answer covers them all. Vaults are not eligible for HIPAA, and that ineligibility applies to every Managed Agents sub-feature. She can write "Not eligible" in the vaults row and repeat it for each other Managed Agents row. Dropping vaults for another way of storing tokens would leave the rest of Managed Agents ineligible too. The sheet's status column should read beta, with the required header `managed-agents-2026-04-01`.